A hand-written function in a lab-results follow-up agent strips old tool outputs and old reasoning from the conversation before every call. The maintainer wants to delete it and let the platform do the trimming. The agent runs in a Claude API organization with HIPAA readiness and handles protected health information (PHI).

The built-in match is context editing, set through `context_management` on `/v1/messages`. It applies two kinds of edits in real time: tool use clearing and thinking clearing. It is eligible for zero data retention, both Legacy ZDR and Enterprise Frontier Safeguards (EFS) ZDR (in beta).

It is not HIPAA eligible, though, so PHI should not be sent through it. A request that succeeds does not change this. For conversations containing PHI, the maintainer keeps the hand-written trimming and sends standard Messages API calls, which are HIPAA eligible.